**Worked example: a solo lawyer sets up the Commercial Counsel plugin**

Suppose a solo attorney who works on purchases from vendors runs the cold-start-interview skill of the Commercial Counsel plugin (`commercial-legal`, in Anthropic's claude-for-legal repository). The skill's instructions lead to the following results in her practice profile, the configuration file the interview writes.

**Integrations.** Assume a Google Drive search call succeeds, Slack is configured but cannot be probed, and no DocuSign connector exists. Under the skill's three-state format, the first two lines read:

```
- ✓ Google Drive — connected (tested)
- ⚪ Slack — configured but not verified. Open your MCP settings to confirm.
```

DocuSign receives ✗ for not found, along with the manual alternative and directions for connecting. If she adds it later, `/commercial-legal:cold-start-interview --check-integrations` refreshes the status.

**Escalation.** She has no hierarchy above her, so Claude is told not to ask "who approves above your threshold." The question becomes "when do you call in outside counsel or a colleague for a second opinion," and her `## Escalation` table shows consult triggers, not internal approval levels.

**Config layout.** At the end of Part 0, `## Who's using this` and `## Available integrations` are written directly after `## Who we are`. The `## Outputs` section is updated so that the work-product header follows her role. For a lawyer, that header is "PRIVILEGED & CONFIDENTIAL — ATTORNEY WORK PRODUCT".

**Playbook side.** She picks purchasing only. The top of `## Playbook` then carries this line:

```
**Active side:** purchasing
```

Her Part 2 answers are saved in `### Purchasing-side playbook`, and questions use the buyer's voice, as in "what's the cap we accept from vendors." The `### Sales-side playbook` subsection stays marked as not configured, with a pointer to the `--side` option for building it.